An Admin API key is a credential for the Admin API, the endpoints under `/v1/organizations` that manage a Claude Console organization. Its value begins with `sk-ant-admin01-`, and an organization admin creates it in Claude Console → Settings → Admin keys. The key covers everything except two areas: service accounts and workload identity federation. When a job has to manage service accounts, authenticate with an OAuth token that has the `org:admin` scope instead.